**Q: OK, Amazon Bedrock doesn't recognize my model ID and Claude Code reports `The provided model identifier is invalid`. How do I find an ID that works, and where does it go?**

It takes two steps. First, in your shell, list the IDs available in your region:

```bash
aws bedrock list-inference-profiles --region your-region
```

Your IAM identity must have the `bedrock:ListInferenceProfiles` permission to run this command.

Second, swap the invalid ID for one from the output. The error message shows the bad ID in parentheses, so you know what to look for. Make the replacement wherever you set the model for Claude Code, or in your pinned model variables if the ID comes from there.